**Q: I've worked through all of Teaching AI Fluency on Claude Academy and I'm a little nervous about the quiz at the end. What should I go back over before I take it?**

Review three areas. The final quiz for Teaching AI Fluency revisits, first, how to teach the 4Ds. Second, it returns to the course's two loops, which are called the Delegation-Diligence loop and the Description-Discernment loop. Third, it covers the assessment and assignment strategies that the course presents. Note the wording of the first area: it concerns how to teach the 4Ds, so reread that material from an instructor's point of view. All three areas are covered within the quiz's 12 questions, and 80% or higher passes.